Don't ask is a Claude Code permission mode that limits Claude to two groups of actions. The first is whatever needs no approval in Manual mode (the mode where only reads run unprompted), such as file reads inside the working directories. The second is the set of tools the user pre-approved. Any action that would otherwise produce a permission prompt is auto-denied.